**I'm new to the math-proof plugin. Say siege proves my statement, gets ambitious, raises the goal, and then the harder version never works out. Do I lose the first result?**

The proved result stays in the ledger and the run can end on it. In the `/math-proof:siege` skill, if the judge (the sub-agent planning each round) raised the goal in an earlier round and the raised statement has not yielded, the concluding rule used from round MIN_ROUNDS on lets it conclude on the goal already proved. It does so by re-stating that goal as the newest [GOAL] line in the claims ledger. In the final round the judge is told to do this rather than let the rounds simply run out.